**I hit my limit on Claude Pro in the middle of a deadline. Is waiting it out really my only option?**

No. Individuals on the paid Claude plans Pro, Max, and Ultra can turn on usage credits. With them enabled, reaching one of your plan's included usage limits doesn't block you. Claude moves you to pay-as-you-go, consumption-based pricing, and what you use from that point is billed at standard API rates. Keep the billing side in mind: usage credits aren't part of your subscription fee. They're charged separately from it and show up on your bill as additional charges.